Structured output defined by a Pydantic model needs no rewrite for the `anthropic` Python SDK 1.x, so a blanket search-and-replace on the argument name would alter working code. Handing the class itself to `stream()`, `parse()`, `tool_runner()` or the non-beta `messages.count_tokens()` remains valid, and it is the only form of `output_format` those helpers take. A dict in the same position has to become `output_config`.

```python
# Class name: keep
client.messages.stream(..., output_format=Order)

# Dict: now passed this way
client.messages.stream(..., output_config={"format": {"type": "json_schema", "schema": Order.model_json_schema()}})
```